**After removing `tunnel-setup` from the cluster, should I also strip `certificates.setupTokenSecret` from my Claude Enterprise MCP tunnel values? I'm worried the next upgrade will break.**

Leave that value where it is. Later upgrades and syncs work without the Secret, so the reference needs no cleanup. A running install doesn't need the setup token, and this command removes the stored copy:

```bash
kubectl -n mcp-tunnel delete secret tunnel-setup
```

One job remains afterward. Deleting the Kubernetes Secret doesn't revoke the token. An Owner still has to revoke it under **Setup tokens** on the tunnel's page in claude.ai. Until it's revoked or expires, its holder can add or revoke a certificate authority on the tunnel.